A ticket from the developer of a fitness class scheduler to her infrastructure colleague reads: "Send me whatever Anthropic needs to know about our bucket." He replies with the bucket's name alone, and she has to work out what else to ask for.

Registering an Amazon S3 bucket for customer-owned storage in Enterprise Frontier Safeguards (EFS, in beta) creates an External Storage, Anthropic's record of the bucket. In the Admin API request, `provider_config` identifies the bucket through four fields:

```json
{
  "type": "aws",
  "account_id": "111122223333",
  "bucket_name": "acme-claude-retention",
  "region": "us-east-1"
}
```

For Amazon S3, `type` is `aws`. She already has `bucket_name`, so two values are missing: `account_id`, the 12-digit ID of the AWS account that owns the bucket, and `region`, the AWS region the bucket is in.